**Coming from other Go libraries, I expected `files, err :=`. But `ListAutoPaging` hands back a single value, so where do errors show up when listing Managed Agents files?**

On the iterator. In the Anthropic Go SDK, `client.Beta.Files.ListAutoPaging` returns an iterator that handles pagination itself, and you drive it with three methods. `files.Next()` advances and serves as the loop condition. `files.Current()` returns the file at the current position. `files.Err()` reports a listing error, and you check it once the loop has ended. Leave out that last check and a failed listing can pass for a complete one.

```go
files := client.Beta.Files.ListAutoPaging(ctx, anthropic.BetaFileListParams{
    ScopeID: anthropic.String(session.ID),
    Betas:   []anthropic.AnthropicBeta{anthropic.AnthropicBetaManagedAgents2026_04_01},
})
count := 0
for files.Next() {
    fmt.Printf("%q\n", files.Current().Filename)
    count++
}
if err := files.Err(); err != nil {
    panic(err)
}
fmt.Println(count, "files")
```